An organization that wants to see Claude spend broken down by its own charge codes, client-matter numbers, or work breakdown structure (WBS) codes can attach those codes to Claude projects and then review most of the resulting spend by code. The figures are available in organization settings and through the API. The feature for this is project tags, in beta on Claude Enterprise plans. Because tags attach to projects, activity that happens outside any project stays untagged.